**Tracking invite requests from members who are not admins**

A member without admin rights may submit a request to invite someone new into the organization. The Claude Compliance API keeps a record of that submission, which can be retrieved by listing activities with `GET /v1/compliance/activities`. To learn whom the request was for, read the email address in the `invitee_email` field. Records of this kind carry the activity type `end_user_invite_requested`.